Customer-owned storage for Enterprise Frontier Safeguards (EFS, in beta) on Claude Platform can be undone only in part. An organization can change its bucket or stop using it, but stopping takes the workspace off EFS. Using this storage can permanently turn on Access Transparency, which records Anthropic personnel access to the data it covers. The bucket should be planned for one Anthropic organization only.